The example headless wrapper in anthropics/cwc-long-running-agents is a shell loop that alternates a builder and an evaluator:

```bash
while grep -q '"passes": false' test-results.json; do
  claude -p "Read PROGRESS.md and build the next unfinished feature per CLAUDE.md."
  VERDICT=$(claude --agent evaluator -p "Review the most recent commit against its spec.")
  [ "$(echo "$VERDICT" | head -1)" = "PASS" ] || echo "$VERDICT" > NEXT_FINDINGS.md
done
```

It repeats while the contract file `test-results.json` still contains a failing feature. The evaluator's verdict is written to `NEXT_FINDINGS.md` unless its first line is `PASS`. Each pass is a fresh context.